**No exceptions, view renders, Claude won't use my app tool. Checklist?**

*MCP App in Claude. The tool is registered in the view.*

Check four causes:

1. **Timing**: you requested the change in the message that opened the app. For a conversation's first view, Claude receives the tools with your next message.
2. **Schema**: the `inputSchema` passed to `app.registerTool` is a plain object, not a schema object. That error hides the view's other tools as well.
3. **Limits or reach**: the view exceeds an app tool limit, such as 64 tools in one view, or Claude can't reach it, for example because it comes from a local server.
4. **Access**: your organization or conversation doesn't have app tools. In an organization without them, the rest of the view continues to work.